The check `if not ev.processed_at: continue` handles queued events when Python code merges a Claude Managed Agents session's history with its live stream. An event without `processed_at` has not been processed yet, and the stream sends it once it has been. The check comes before the ID is added to the dedupe set:

```python
for ev in history:
    if not ev.processed_at:
        continue
    seen.add(ev.id)
    yield ev
```

Because its ID stays out of `seen`, the copy that later arrives on the stream is treated as new and yielded.